`BetaLimitedNetworkParams` is the C# SDK type that gives a Claude Managed Agents (beta) cloud environment limited networking. It is assigned to `Networking` on a `BetaCloudConfigParams`, which in turn is the `Config` of the create call. The example constructs it with nothing set. `AllowedHosts`, `AllowPackageManagers` and `AllowMcpServers` should be set only if the job needs them.

```csharp
using Anthropic.Models.Beta.Environments;

var environment = await client.Beta.Environments.Create(new()
{
    Name = "my-dev-env",
    Config = new BetaCloudConfigParams { Networking = new BetaLimitedNetworkParams() },
});
```